**`egressProxyUrl` in the Windows registry**

`egressProxyUrl` is set on Windows as a `REG_SZ` registry value, and it pins the proxy that Claude Desktop on 3P uses regardless of the OS settings. Create it under `HKLM\SOFTWARE\Policies\Claude`. If the rest of your registry policy lives under `HKCU\SOFTWARE\Policies\Claude`, put it there instead. The app ignores `HKCU` policy when machine policy is present. Pinning needs Claude Desktop 1.44121.1 or later, and the app must be quit and reopened to read the value.